# How to move developers to a new Claude Code release behind an LLM gateway

This procedure is for an administrator whose developers reach their model provider through an LLM gateway, the organization's own service that forwards Claude Code's requests upstream.

**Step 1: Hold developers on a tested version.** Set `requiredMaximumVersion` to pin Claude Code, or use `DISABLE_UPDATES` if your organization ships Claude Code through its own distribution channel. With the pin in place, you choose when a release's behavior changes reach developers.

**Step 2: Read the changelog entry.** Go through the new release's entry while the pin is still at the old version.

**Step 3: Test the release against the gateway.** Run the new version through the gateway before developers receive it.

**Step 4: Look for `400` errors that name a new field.** Claude Code releases add `anthropic-beta` values and request body fields, and a gateway that hasn't kept up shows `400` responses in its log. The remedy is to forward `anthropic-*` headers and request bodies verbatim.

**Step 5: Review what changes silently.** A test with no errors doesn't show that behavior stayed the same, because three areas depend on the installed version and change without failing:

- the feature-flag defaults built into the release
- the assumptions Claude Code makes about a model's capabilities
- the default model for new sessions and the models that aliases resolve to

A setting exists to keep each area constant across upgrades, so confirm that the ones you rely on are in place.

**Step 6: Raise the pin.** Do this only after reading the changelog entry and completing the gateway test.